**Which plans get the built-in browser in Claude Cowork, and where do admins control it?**

The built-in browser is available in the Cowork desktop app on four plans: Pro, Max, Ultra and Team. This is the browser that Claude opens in the Cowork side panel, separate from your own, when a task involves opening a site, reading a page or filling a form. Note that Anthropic ties its availability to the desktop app specifically, even though Claude Cowork itself also runs on web and mobile. On Enterprise, admins manage the built-in browser in Organization settings → Cowork.